**Pinecone MCP server in the Pinecone plugin for Claude Code**

The Pinecone MCP (Model Context Protocol) server is available through the Pinecone plugin for Claude Code. With it, Claude can create indexes in the Pinecone vector database, describe them, upsert to them (insert or update records) and query them. The server offers seven tools:

```
list-indexes
describe-index
describe-index-stats
search-records
create-index-for-model
upsert-records
rerank-documents
```